A logistics company has an onboarding script that invites each new dispatcher-tools engineer into its Claude Console organization. The script has always authenticated with an API key. In mid-January 2027 the developer copies it to a second organization, and there the invitation step doesn't work.

The likely cause is a default that changed on January 7, 2027. Since that date, API keys by default can no longer perform sensitive actions in a Claude Console organization, and inviting members is one such action. The credential to use for these actions is an access token, so the developer should switch the invitation step from the API key to an access token. The first organization may still work only because Anthropic turned on a setting that lets API keys perform sensitive actions for most organizations whose keys had recently done so.